The memory tool of the Claude API (Claude 4 and later models) uses `tool_use` and `tool_result` blocks. Claude requests an operation in a `tool_use` block. The application runs it against storage it controls and answers with a `tool_result` block, whose `tool_use_id` repeats the request's `id`.

```json
{"type": "tool_use", "id": "toolu_01C4D5E6F7G8H9I0J1K2L3M4", "name": "memory", "input": {"command": "view", "path": "/memories"}}
```

```json
{"type": "tool_result", "tool_use_id": "toolu_01C4D5E6F7G8H9I0J1K2L3M4", "content": "Here're the files and directories up to 2 levels deep in /memories, excluding hidden items and node_modules:\n4.0K\t/memories"}
```